**Questions and answers on how triage-nda grades NDA clauses**

The triage-nda skill, in the legal plugin of Anthropic's knowledge-work-plugins repository, has Claude classify non-disclosure agreements (NDAs) as GREEN (standard approval), YELLOW (counsel review) or RED (full legal review). Its analysis is not legal advice.

*What does it check about governing law?*
It looks for a well-established commercial jurisdiction, with governing law and jurisdiction in the same or related jurisdictions. Standard NDAs should have no mandatory arbitration, as litigation is generally preferred for NDA disputes. A reasonable jurisdiction fits GREEN, an acceptable but non-preferred one is YELLOW, and a highly unfavorable one with mandatory arbitration is RED.

*What else does GREEN need?*
Every condition must hold. The NDA is mutual or unilateral in the appropriate direction, has all standard carveouts, and runs 1-3 years with 2-5 years of survival. It has no non-solicitation, non-compete or exclusivity, and any residuals clause is narrow. Remedies are standard with no liquidated damages, disclosure to employees, contractors and advisors is permitted, return/destruction has a legal/compliance retention exception, and the definition of confidential information is reasonably scoped.

*Which small departures mean YELLOW?*
Examples are minor asymmetry in a mutual NDA, such as slightly broader permitted disclosures for one party, and marking requirements that are workable. A missing explicit retention exception, likely implied but worth adding, also qualifies, as do unusual but non-harmful provisions like an obligation to notify of a potential breach.

*Which clauses push an NDA to RED?*
Triggers include an overbroad definition that could capture public or independently developed information, a broad residuals clause that effectively creates a license to use confidential information, and a hidden IP assignment or license grant. Liquidated damages or penalty provisions count too, as do audit rights without reasonable scope or notice requirements.